**Moved from my personal plan to our company's Team plan, same computer, and my old Claude Science projects aren't listed. Where did they go?**

They're still in the earlier sign-in's folder. The Claude Science desktop app (closed; Claude Science is now in Claude) doesn't automatically show projects created under another sign-in on the same computer. There are two ways to reach them. Select the **Review** button on the banner at the top of the home screen, or go to **Settings** > **General** > **Account** and select **Review** next to **Access previously saved Claude Science work on this computer**.

One exception applies on Team and Enterprise plans: if there's no banner and the setting is grayed out, your admin controls it.